# Compatibility Risks in the Zoom Probe SDK

Anthropic's knowledge-work-plugins GitHub repository includes a partner-built Zoom plugin, a Claude plugin for planning, building and debugging Zoom integrations. Among its skill files is a reference on versioning and compatibility for the Zoom Probe SDK. For the upgrade procedure itself, that reference defers to the plugin's standard SDK upgrade workflow, kept in `general/references/sdk-upgrade-workflow.md`. What it adds is a list of four risks particular to the Probe SDK.

Two of the four are cases of naming drift, meaning that the same thing is called by different names in different places. The first concerns the renderer option: Probe SDK docs and examples vary between `type` and `rendererType`. The second concerns the report object, whose fields drift in two pairs, `basicInfo` against `basicInfoEntries` and `supportedFeatures` against `featureEntries`. The reference names both forms in each pair without saying which release uses which. Its upgrade checklist does include a matching step, which is to validate the report schema adapter and the downstream consumers of the report.

The other two risks concern the browser environment. One is the age of the browser support table compared with current browser versions, since a table can fall behind the browsers now in use. The other is a mismatch in runtime URL overrides for the JS and WASM (JavaScript and WebAssembly) files.